**Where `completed` and `failed` are allowed**

`completed` and `failed` are the `tool_result` `status` values that mark a call as ended on the Claude Messages API. Either can appear on the first result of any tool that the application runs, and that call doesn't need the wait tool:

```json
{ "type": "tool_result", "tool_use_id": "toolu_01", "status": "completed", "content": "3 files changed." }
```

Batch processing is the exception. There, a `tool_result` block can't include `status` with any value.